**Log lines from runners that register or poll through the Agent Proxy**

`on the way through the self-hosted agent proxy at` and `refused the connection (no readable reply)` are messages that a Claude Code runner can log when it registers or polls through the self-hosted Agent Proxy. Treat either one like a failure to reach the proxy. Check the connection (proxy running, host name resolved, port reached), the TLS side (TLS port, certificate host and expiry, trust in both certificate authorities), and the runner's CA and client certificate files (valid PEM, client key matching the client certificate).